To turn a Claude Code session you began yourself into a fresh project, have Claude build the project from it: Claude reads the session, then puts **Setup recommendations** into the new project conversation and waits for your confirmation. Nothing halts the old session. It remains listed, and a turn in progress carries on until you stop it, which matters if you want only the project working. The menu path is **Continue in project > Continue as new project**. Projects are in public beta, and this path doesn't appear on Team or Enterprise plans.